A startup founder has lost two experienced developers in a few months and suspects that her salaries have fallen behind what other employers pay. Before the next round of offers, she wants to see how her pay for senior technical staff compares with the wider market.

The Human Resources plugin in the Claude marketplace lists compensation analysis among its uses. The listing illustrates it with a prompt about the very role that concerns her: "Benchmark our senior engineer compensation against market data". To benchmark here means to compare the company's own pay with an outside reference, and the prompt names market data as that reference.

Her route is to add Human Resources through the "Add to Claude" button on its claude.com listing and then make that request. The same plugin also covers recruiting, onboarding, performance reviews and policy guidance.